**Our lockfile pins the Anthropic Ruby SDK somewhere below 1.64. Can we start calling `client.files` for Claude uploads as is, or do we bump first?**

Bump first. The Claude Files API is out of beta, and the way to use it from Ruby is `client.files` with no beta header, but that needs version 1.64.0 or later of the Anthropic Ruby SDK. A pin below that number doesn't meet the requirement. Once you're on 1.64.0 or newer, an upload is simply this, with nothing beta-related added:

```ruby
require "pathname"

file = client.files.upload(
  file: Anthropic::FilePart.new(Pathname("report.pdf"), content_type: "application/pdf")
)
```